**Reading a run thread with no gaps and no repeats**

Two behaviors of Claude Managed Agents (beta) can lose events from a workflow run's thread. First, the server writes the thread's first event only after `session.thread_created`, so an immediate listing can come back empty. Second, a thread's stream never resends past events, so anything written between a listing and a later connection would go unseen. Reversing the steps closes the gap: connect to the thread's stream, then list its events. Some events may then arrive through both routes, so discard each streamed event whose `id` already appeared in the list.